**My Spring AI MCP tool takes a `state` string, and I want to say that it should be a code like CA. Can I describe a single argument, or only the whole tool?**

You can describe both. In a Spring AI Java Model Context Protocol (MCP) server, `@Tool` carries the description of the tool, and `@ToolParam` carries the description of an individual parameter. The alerts tool in the Java weather server has the same kind of argument as yours:

```java
@Tool(description = "Get weather alerts for a US state")
public String getAlerts(
    @ToolParam(description = "Two-letter US state code (e.g. CA, NY)") String state
) {
    // Returns active alerts
}
```

Place `@ToolParam(description = "...")` directly in front of the parameter's type, as shown for `String state`.